**Our app is split into a frontend repo and a backend repo. I'd like one Claude agent to work on both in the same Managed Agents session. What does that look like in Python?**

Build a `resources` list with two `github_repository` entries, each cloned into its own directory, and pass it when you create the session with the Python SDK. Claude Managed Agents is in beta. Here `agent` and `environment` are objects you created earlier:

```python
resources = [
    {
        "type": "github_repository",
        "url": "https://github.com/org/frontend",
        "mount_path": "/workspace/frontend",
        "authorization_token": "ghp_your_github_token",
    },
    {
        "type": "github_repository",
        "url": "https://github.com/org/backend",
        "mount_path": "/workspace/backend",
        "authorization_token": "ghp_your_github_token",
    },
]

session = client.beta.sessions.create(
    agent=agent.id,
    environment_id=environment.id,
    resources=resources,
)
```

The frontend code is cloned into `/workspace/frontend` and the backend code into `/workspace/backend`.